A freelance accountant managing a client's books in Zoho Books has two jobs this afternoon. One tax entry needs reviewing and correcting, and a payment from a customer appears to have been recorded twice. He asks which automated tools touch those records.

Both areas are covered by the Zoho Books plugin in the Claude marketplace on claude.com, which connects MCP to Zoho Books for automated billing and finance workflows. It lists these four tools:

```
list_taxes
update_tax
get_customer_payment
delete_customer_payment
```

The first pair lists taxes and updates a tax; the second pair retrieves and deletes a customer payment, as their names indicate. Before depending on them, he should note the marketplace's caution that Anthropic cannot verify developers' tools will work as intended or that they won't change, and that only trusted developers' plugins should be used.